**Our router switches among Opus, Sonnet and Haiku models. Which IDs can I allow for requests that include the browser toolset?**

Eight IDs across those three families support Claude's browser use tool (`browser_toolset_20260801`):

- **Opus:** `claude-opus-5-6`, `claude-opus-5-5`, `claude-opus-5`, `claude-opus-4-8`
- **Sonnet:** `claude-sonnet-5-6`, `claude-sonnet-5-5`, `claude-sonnet-5`
- **Haiku:** `claude-haiku-5-5`

Opus has four supported models and is the only one of these families with a 4-series entry. Sonnet has three, and Haiku has one. The tool is declared with `{"type": "browser_toolset_20260801"}` in the `tools` array of a Messages API request. Several Fable and Mythos models support the tool as well, in case your router grows to include those families.